Plain clicks work in a wedding venue's seating-chart agent, yet dragged tables start from the wrong place. The developer sends downsized screenshots and converted only `coordinate`.

A Python driver for the Anthropic SDK's beta computer toolset (`BetaAbstractComputerToolset20260801`) needs the screenshot-to-display conversion on each `coordinate` and each `start_coordinate` before acting, because the SDK scales nothing. A `zoom` `region` is scaled by the same factor. The position returned by `cursor_position` takes the reverse conversion. A click or scroll that has no `coordinate` happens at the cursor, so no conversion applies to it.

```python
from anthropic.tools import ToolError

SCREENSHOT_SIZE = (1280, 720)
DISPLAY_SIZE = (2560, 1440)

def to_display(coordinate: list[int]) -> tuple[int, int]:
    x, y = coordinate
    width, height = SCREENSHOT_SIZE
    if not (0 <= x < width and 0 <= y < height):
        raise ToolError(f"[{x}, {y}] is outside the {width}x{height} screenshot")
    return x * DISPLAY_SIZE[0] // width, y * DISPLAY_SIZE[1] // height

def to_screenshot(x: int, y: int) -> tuple[int, int]:
    width, height = DISPLAY_SIZE
    return x * SCREENSHOT_SIZE[0] // width, y * SCREENSHOT_SIZE[1] // height
```